**Cloud marketplace organizations and Linked billing**

Cloud marketplace billing, through AWS, Google Cloud, or Azure, makes a Claude organization ineligible to be charged with Linked billing, the Claude Platform OAuth beta that lets an app bill Claude API requests to its customers. The refusal comes at one of two points: when the organization tries to link the app, or on each request billed to it afterward. Because the second case exists, a completed link doesn't show that such an organization can be billed.